**Q: So once the privacy-legal dsar-response skill has written the reply, it emails the requester for me, right?**

No. The dsar-response skill in Anthropic's claude-for-legal repository tells Claude to output a draft and not to send it, because a human reviews and sends the response.

The order of work for a Data Subject Access Request (DSAR) runs like this. Claude is told to classify the request type and check the escalation triggers; if any fire, the request gets routed before anything else proceeds. Next come identity verification, a walk through the systems list (every place user data lives), the exemption analysis and the draft itself. After outputting the draft, the skill tells Claude to log the DSAR according to the house process.